**What a Claude Code skill contains**

A Claude Code skill is a directory, not a single file. Its `SKILL.md` file can sit alongside templates that Claude fills in, example outputs that show the expected format, or scripts that Claude executes as part of the workflow. The legacy `.claude/commands/` format worked differently: it was one flat file, so everything had to live in the prompt itself.